**MCP tunnels Admin API migration: old and new values**

The MCP tunnels Admin API surface on Claude Platform (research preview) is deprecated in favor of the Tunnels REST API. Migration replaces three values:

| Item | Previous | Current |
| --- | --- | --- |
| Path | `/v1/organizations/tunnels` | `/v1/tunnels` |
| Beta header | `mcp-tunnels-2026-05-19` | `mcp-tunnels-2026-06-22` |
| WIF token scope | `org:manage_tunnels` | `workspace:manage_tunnels` |

WIF stands for Workload Identity Federation, through which the access token is obtained. The previous surface continues to work during a migration window.